# Design note: when a Claude Code display setting doesn't get the final say

Some display keys in Claude Code yield to other controls. Knowing the order explains why a saved value can seem to be ignored.

## Transcript detail

The baseline is a collapsed transcript: each tool call is reduced to a short summary, such as the command and how many lines it printed. `Ctrl+O` expands the whole transcript on demand.

From strongest to weakest, the controls are:

1. **The `--verbose` flag**, which wins over the `viewMode` and `verbose` keys, for one session only.
2. **The `viewMode` key**, which names the starting view (`"default"`, `"verbose"` or `"focus"`). When present, it overrides the sticky `/focus` selection and `verbose`. It is unset by default.
3. **A sticky `/focus` selection**, meaning your last choice made with that command, which overrides `verbose` every session.
4. **The `verbose` key**, shown in `/config` as **Verbose output**, default `false`. When `true`, the full input and output of every tool call print inline as the call happens. An older version's value in `~/.claude.json` counts only if no settings file sets the key.

Both keys are accepted in user, project, local and managed settings. Consider this file:

```json
{
  "verbose": true,
  "viewMode": "default"
}
```

A developer debugging a hook, an MCP server or a long shell command would still start with truncated output, because `viewMode` prevails. Changing it to `"verbose"`, or passing `--verbose` for the session, gives full output.

## Renderer

The `tui` key, which picks the `"fullscreen"` or classic `"default"` terminal renderer, has a fixed exception. A background session opened from agent view is always drawn with the fullscreen renderer, even when `tui` is `"default"`.